**Q: What happens if I write a config update to srt's control pipe really early, before the sandbox has finished starting? Could I use that to set the startup rules?**

The update is kept, but don't rely on it for startup rules. The Anthropic Sandbox Runtime (srt) starts reading its `--control-fd` channel only once the sandbox is up, so an earlier line waits in the channel. It is not lost, and the config the sandbox starts with cannot overwrite it.

Such a line may be read while the command is still being wrapped, and then it becomes the config the command is wrapped with, filesystem rules included. Whether that happens depends on how long the wrap takes; on Linux, a deny glob over a large tree is long enough. A rule the command must start under belongs in the settings file.